**I juggle a few Google accounts, and Google is asking me to allow the Claude Console. Which account do I choose, and can I skip that broad-sounding checkbox? This is for Claude Models on Google Cloud (Anthropic managed).**

Choose the account you use in the Google Cloud console. As for the checkbox, don't skip it. Google might show this consent screen when you open the Claude Console for Claude Models on Google Cloud (Anthropic managed). If the screen includes a checkbox labeled **See, create, edit, and delete your Anthropic-managed Claude Platform resources**, select it and then click **Continue**. Leaving it unselected means the Claude Console can't connect, and it asks you to try again.